# Code review: four cleanup commands that Claude Code flags

A teammate wrote these cleanup commands for Claude to run in a Claude Code session. Claude Code checks each `rm` for a critical path, a directory that it protects from removal, such as the filesystem root or the working directory. All four count as critical-path removals.

```bash
rm -rf "$DIR"/*
rm -rf "$TMPDIR/mnt"
D=$(pwd); rm -rf "$D"
rm -rf logs/*/*
```

**Line 1.** The glob sits directly under a shell variable. With `DIR` empty, the removal starts at the filesystem root. A trailing slash in that position is flagged for the same reason, and so is `rm -rf "$1"/*` or the `$@` form when the command never gives the positional parameter a value. Suggested change: write a literal path, or guard the expansion as `rm -rf "${DIR:?}"/*` so that the shell stops with an error when the variable is unset or empty.

**Line 2.** One common top-level directory name follows the variable. An empty `TMPDIR` would turn the target into `/mnt`. Names such as `tmp`, `usr`, and `Users` trigger the same rule.

**Line 3.** `D` is assigned in the same command from a substitution that prints a directory, so it can hold the working directory. With `$(git rev-parse --show-toplevel)` it could hold the repository root, which is flagged too. Suggested change: use a literal path.

**Line 4.** Some targets ending in `/*` or `/*/` count because Claude Code can't work out in advance which directories they reach. `rm -rf logs/*/` and `cd logs && rm -rf a/*` belong to this group as well.